**I don't know which pieces make up a Managed Agents agent. Will the Claude Console prompt me for them, or do I have to know the structure up front?**

The Console guides you. Its visual agent builder for Claude Managed Agents, currently in beta on every model, walks through an agent definition one field at a time:

- **Model and system prompt:** pick a model, then write the system prompt in a full-width editor.
- **MCP servers:** add remote MCP servers by URL and authenticate the agent to act on your behalf.
- **Tools:** extend the agent with a pre-built agent toolset and MCP tools.
- **Skills:** attach Anthropic or custom skills from your organization's library.

While you fill these in, Console also shows the equivalent API request, which you can copy into code later.